**Q: Claude Code on Bedrock. Typed `/code-review ultra`, got what looked like an ordinary review. Bug?**

That's expected behavior. Ultrareview, the deeper review that runs in the cloud, isn't available on Amazon Bedrock, Google Cloud's Agent Platform, or Microsoft Foundry. On any of those three providers, Claude Code answers `/code-review ultra` by running a local review in your session instead.

So the findings you received came from the local review, the kind plain `/code-review` performs, which looks for correctness bugs in your changes and reports them in the conversation. They didn't come from the cloud review. Running the real ultrareview requires authentication with a claude.ai account, among other requirements.